Priya handles vendor reviews at a logistics firm that is rolling out Claude for Work. A colleague told her that location use "can be switched off," another said it can't, and she wants one clear answer for her notes.

Both colleagues are partly right. On Anthropic's commercial products, such as Claude for Work and the Anthropic API, location data serves two separate purposes. The first is optional collection that enhances product features like web search. Administrators and individual team members can disable it in their settings. The second is mandatory collection for security and anti-abuse, which has no off switch.

Priya records two lines: feature-related location use can be disabled, and security-related location use cannot be toggled off by anyone on the team.